**Q: Zoom React Native Meeting SDK: README sends me to `annotated.html` for the API list. Is that the current reference?**

No, according to the "Deprecated and Contradictions Notes" in the Zoom plugin for Claude (in anthropics/knowledge-work-plugins). Those notes record that the package README references `react-native/annotated.html` for the full API list, while the current typed reference entrypoint is `modules.html`.

The plugin's notes classify the mismatch as a documentation routing inconsistency across versions. A developer looking for the current typed reference of the React Native Meeting SDK wrapper should therefore start from `modules.html`, even though the README names the other page.